**Monitoring `mirror_error`**

`mirror_error` messages are what an application should watch to detect data loss in a Claude Agent SDK `SessionStore`, the adapter that mirrors session transcripts to your own backend. Each one means a batch of entries was dropped instead of stored. The loss is permanent on a run resumed from the store: that run's local transcript is deleted at run end, so the dropped batch has no surviving copy. A TypeScript check on each message from the iterator:

```typescript
if (message.type === "system" && message.subtype === "mirror_error") {
  console.error("Session store dropped a batch");
}
```